Saving the final answer in the conversation history depends on the order of two lines. Anthropic's Python inventory agent for the Claude API stores each assistant response first and only then decides whether to go around again. The concluding response is thus recorded like all the earlier ones.

```python
messages.append({"role": "assistant", "content": response.content})
if response.stop_reason != "tool_use":
    break
```

The decision rests on one field. If Claude has calls for the program to run, it reads `"tool_use"`, and anything else means the loop is done. That field is `stop_reason`.